The initiating-coverage skill in Anthropic's anthropics/financial-services repository includes writing-style rules in its quality checklist for initiation reports. The first is to lead with numbers, and the checklist's example is "Revenue grew 15% to $1.2B" rather than "Strong revenue". Writers use "vs." and not "versus", stay direct and concise, keep a professional institutional tone throughout, and avoid informal language.